**Q: I'm new to GoHighLevel and every morning I stare at a long task list with no idea where to begin. Can Claude sort out my day for me?**

With the Task Manager for GoHighLevel plugin, that is the job of the `plan-my-day` skill. It builds a plan from your GoHighLevel tasks, taking in those that are overdue, those for today and those for later. The tasks come in a sensible order, and each one shows the customer behind it. The plan can cover a day or a week. The skill is meant for questions such as what to do today or what is on your list.